How much test setup does the project need? Two developers at a solar installer disagree. One is writing an alert for administrative changes, and the other a tool that downloads project files from Claude.

Both are right about their own work, because a sandbox for the Claude Compliance API depends on scope.

The alert reads only the Activity Feed, the record of who did what and when. No Claude Enterprise organization is required. An organization admin enables the Compliance API on an eligible standalone Claude Console test organization and queries the feed with a new Admin API key.

The download tool needs the chat, file, project, and session endpoints, which take a Compliance Access Key and a Claude Enterprise sandbox organization. Linking that sandbox to a Claude Console organization under the same parent lets the team test every endpoint, using each key type for its part.